**Q: I asked Claude Fable 5 a fuzzy "which way should we go" question and got a tour of every alternative. How do I get a pick?**

That is overplanning, which Claude Fable 5 can do when a task is ambiguous. This prompt counters it:

```text
When you have enough information to act, act. Do not re-derive facts already established in the conversation, re-litigate a decision the user has already made, or narrate options you will not pursue in user-facing messages. If you are weighing a choice, give a recommendation, not an exhaustive survey. This does not apply to thinking blocks.
```

The opening sentence pushes toward action. The line asking for "a recommendation, not an exhaustive survey" addresses your case directly. The last sentence exempts thinking blocks, so the restriction does not reach the model's reasoning.